**A stray space at the end of a value**

Text copied from a form often carries an extra space, and `"Support "` with its trailing space is not a valid project tag value in the Claude Admin API, where project tags are in beta. `Support, Tier 2` is valid, since inner spaces and commas are fine. `ANTHROPIC:team` fails for another reason: no value may begin with `anthropic:` in any letter case. The character rules for tag values also set the length at 1–256 characters.